**The closing message in the k12-lesson-differentiation skill**

Anthropic's `k12-lesson-differentiation` skill delivers four artifacts: a teacher plan and three tier sheets. It also prescribes how the chat message that hands them over must end. Three items appear in a fixed order: a learner-variability statement, next steps specific to the lesson, and a question about whether the teacher is satisfied. Each has to be written in the chat message itself. Saying it only inside the printed plan does not count.

The learner-variability statement belongs to the first output turn and applies when Claude never asked about specific learner needs. That question is called the R8 question, after the skill's rule on scope and defaults. Claude tells the teacher that UDL defaults were applied, such as sentence stems and a vocabulary glossary on all three tier sheets, and invites details about multilingual learners or students with IEPs or 504 plans. The one reason to skip the statement is that the teacher already supplied learner information, and in that case Claude reflects the information back.

Next steps also belong to the first output turn. Claude offers 3–4 iteration options of one short line each, tied to this particular lesson. The skill's examples are a tiered ELD layer with WIDA-banded sentence supports, IEP-goal-specific scaffolds for a named goal area, a fourth intervention tier below the prerequisite, and tightening scope to the exit ticket only. One of the options must be the FA follow-up prompt from the subject reference file, which is the skill's file for the lesson's subject.

Wherever the message mentions the sheets, it calls them by their group names and notes the association once, as in Group A = below grade level.